An architecture firm wants an agent to enter design competitions: fetch each brief, then submit drawings. The browser sits on another machine, reached at a DevTools URL. Can both file steps be switched on?

Each has a condition under the browser toolset, in beta in the Claude Python and TypeScript SDKs. The shipped path check sees only the SDK process's filesystem, so for a remote browser:

- **Uploads:** leave `file_upload` off unless the driver checks upload paths where the browser runs, with a `BetaFilePolicy` of its own. A `BetaFilePolicy` vets each upload's paths and document IDs, and decides whether Claude sees a download's path.
- **Downloads:** have the browser refuse them unless its own host has the confined download setup.

Enabling `file_upload` also requires a `confirm` callable, or the constructor raises a configuration error.